An appliance maker's repair assistant answers technicians' questions one at a time, and some answers are wrong. Before adding reviewer agents, which would multiply the cost of every answer, the developer should improve the single agent.

Claude Managed Agents (beta) offers three levers for such an agent. First, give it the documents and tools it needs, such as the service manuals. Second, tell it in its `system` prompt to check its own work before it replies. Third, raise its effort above the model's default. Effort is a setting on the agent's model, written in the form `model: {"id": ..., "effort": ...}`, where `id` names the model and `effort` holds the level.

One limit applies to Claude Fable 5.2 and Claude Mythos 5.2: on those two models, effort should go above `high` only where a gain has been measured. The developer would test on real technician questions before choosing a higher level.